The Clinical Trials Connector for Claude, which gives Claude access to ClinicalTrials.gov, provides six tools. Its listing in the Claude marketplace on claude.com names them in this order:

- `get_trial_details`
- `search_by_eligibility`
- `analyze_endpoints`
- `search_investigators`
- `search_trials`
- `search_by_sponsor`

Four of the six names begin with `search`. The remaining two are `get_trial_details` and `analyze_endpoints`.